Roughly half as many subagents is what Anthropic measured at `high` effort when Claude Fable 5.2 received a longer explanation of subagent cost in place of a shorter version. That explanation sits in the subagent tool's description. Alongside the added session cost, a rewritten description should tell the model which cases justify delegation, which do not, and how to brief any subagent it launches. Developers adapt the wording to their own requirements.